Two engineers at a campsite-reservation service disagree about how to describe the arguments of the functions that Claude will call. One has JSON Schemas left over from an older service, and the other prefers Zod. They assume that one of them must rewrite everything.

Both formats are accepted. The tool helpers in the Anthropic TypeScript SDK create and run tools (functions the model can call) in the Messages API, and a tool's input can be described with a Zod schema or a JSON Schema. Going with Zod takes two imports: `betaZodTool` from the SDK's beta helper path, and `z` from the `zod` package.

```typescript
import { betaZodTool } from "@anthropic-ai/sdk/helpers/beta/zod";
import { z } from "zod";

const pitchTool = betaZodTool({
  name: "find_pitch",
  inputSchema: z.object({ campsite: z.string() }),
  description: "Find a free pitch at a campsite",
  run: (input) => `Pitch 7 is free at ${input.campsite}`
});
```

The finished tools are then run with `client.beta.messages.toolRunner()`.